Podcast networks subscribe to an editing suite that writes show notes with Claude Opus 5.6, and the suite's infrastructure lives on AWS. One network wants its own team reviewing safety-monitoring findings. The developer must pick between two AWS routes before promising anything.

Enterprise Frontier Safeguards (EFS) is built for that request: eligible customers use supported models while the vendor or customer holds the bucket of safety data. EFS for customer traffic is in beta on the Messages API on both AWS offerings, but coverage is unequal. Amazon Bedrock (bedrock-runtime) lists Claude Fable 5.2, Claude Fable 5.1 and Claude Fable 5, with no Opus, Sonnet or Haiku model. Claude Platform on AWS lists all models.

Since Claude Opus 5.6 is absent from the Bedrock list, Claude Platform on AWS is the route to choose. Bedrock would mean a Fable model and Bedrock's own setup steps. Anthropic's approval is required to offer EFS.